During training, a language model learns meanings for numbers rather than for written words. It learns about ID 4062, for instance, and not about the word "quick" itself. Consequently, the set of token IDs it uses, called the vocabulary, is part of the model and stays unchangeable once training is done. Any specific model, including a Claude model, is for this reason said to be "locked to a tokenizer".